**Two tool calls never ran: building the follow-up**

Say a safety classifier stops Claude Opus 5.6 while two of its tool calls are unfinished, and the application keeps the partial response in the history. The follow-up `user` message that explains the refusal should begin by accounting for both calls, using two error `tool_result` blocks. Had the application discarded the whole stopped response, it would place the explanation differently: at the end of its most recent `user` message, as a `text` block.